Complex content is treated differently depending on the file format that Claude is asked to generate. For spreadsheets, a complicated dashboard should be split into multiple focused workbooks rather than packed into one file. Slide decks and PDF documents, in contrast, were reported to generate very reliably with complex content. A Claude Cookbook notebook on financial applications (October 15, 2025, using `claude-sonnet-5-5`) made these observations about Claude's Excel, PowerPoint and PDF Skills.